"How will we know the replacement does the same thing?" asks an operations director whose warehouse depends on an old Java inventory application. His developers want to modernize it, and he fears that orders will be handled differently afterward. The developers are looking at Code Modernization, a plugin in the Claude marketplace that is started with `/modernize`. It first produces a plan for the user to approve. With approval given, it carries out one of three kinds of work: an upgrade, a rewrite or a rebuild. According to the plugin's listing, that work comes "with independent proof that the new code behaves like the old." This is the listing's own claim, and it speaks to the director's question, since the proof concerns whether old and new behavior match.